A practice manager hears that the paperwork is done and prepares to tell staff that every desktop and cloud tool is now fine for patient records. The Primary Owner of the Claude Enterprise organization has just applied the unified HIPAA configuration.

Her announcement is premature, because applying the configuration doesn't turn any cloud feature on. The Business Associate Agreement (BAA) covers these features only once an Owner has them on:

- Local Claude Code sessions in the Code tab of Claude Desktop: Desktop on
- Cowork (local mode): Cowork on, with a BAA accepted after December 2, 2025
- Unified Claude, which combines chat and Cowork: Chat and Cowork unified on
- Claude Code cloud sessions: cloud sessions on
- Remote Control: turned on
- Scheduled tasks in the cloud: turned on after unified Claude

An Owner should wait one hour after applying before turning on any cloud feature.